List Academy Enrollments is a beta endpoint of the Claude API that returns the Claude Academy course enrollments of an organization's current members. With curl, it is a GET request to `/v1/organizations/academy/enrollments` with two headers:

```bash
curl https://api.anthropic.com/v1/organizations/academy/enrollments \
    -H 'anthropic-version: 2026-10-21' \
    -H "Authorization: Bearer $ANTHROPIC_API_KEY"
```

The environment variable holds an Admin API key with the `read:academy` scope. Only Claude Enterprise organizations can use the endpoint. It is not available to Claude Platform (Claude Console) organizations or to organizations with HIPAA readiness enabled.